Priya runs two agents for a market research shop. One roams many websites she cannot list in advance, while the other only ever talks to a single pricing service, and she would like their network access to match.

In the beta Claude API, a `cloud` environment created with `POST /v1/environments` has a `networking` policy with exactly two forms. `{"type": "unrestricted"}` grants unrestricted network access, which fits the roaming agent. `{"type": "limited"}` fits the pricing agent and is tuned by three fields: `allowed_hosts` lists the domains the container can reach, `allow_mcp_servers` opens MCP server endpoints configured on the agent, and `allow_package_managers` opens public package registries.

```json
{
  "name": "pricing-agent",
  "config": {
    "type": "cloud",
    "networking": {
      "type": "limited",
      "allowed_hosts": ["api.example.com"]
    }
  }
}
```

Both boolean fields default to `false` at creation.